A finance engineer needs figures from quarterly reports fed into a script and is tempted to use every prompting trick he knows. Anthropic's "Best practices for prompt engineering for 2026" says the art lies in selecting the right combination for a specific need, not in using every technique available. Its sample prompt for extracting metrics as JSON combines five. It gives explicit instructions on what to extract and context, namely that the data is for automated processing. It shows an example structure:

```
{
  "revenue": "value with units",
  "profit_margin": "percentage",
  "growth_rate": "percentage"
}
```

It grants permission to express uncertainty: "If any metric is not clearly stated in the report, use null rather than guessing." It finishes with format control: "Begin your response with an opening brace: {". That sample uses no role prompt, XML tags or chain of thought.